**We're designing one agent spec for several languages. Which mid-loop adjustments to the Claude tool runner can we count on everywhere?**

Changing the output token limit is the adjustment you can plan on while the beta tool runner's loop is running. When the history needs to get shorter, the route is to compact the conversation.

Three other operations depend on the SDK: appending messages, retrying a turn, and editing a tool result before it is first sent. Check each language before writing those into a shared spec. Go shows how far behavior can differ, since its runner always appends the assistant message and tool results, while Java skips that append when you call `setNextParams()` in the loop. In every language, avoid editing content that the runner has already sent.